An integration that saves the identifier of a Zoom Team Chat user or bot should keep the value unchanged, exactly as it arrived, and should handle it as opaque, a single unit whose contents are not interpreted. These identifiers are called JIDs. The advice on storing and treating them this way comes from the JID formats guide in the team-chat skill of the partner-built Zoom plugin for Claude, found in the anthropics/knowledge-work-plugins repository.